**Recording a reviewer's verdict on each skill test case**

After a person reviews the outputs of an Agent Skill evaluation, their comments should be stored per test case in the workspace that holds the eval results. A case with a problem gets a written comment, while a case that looked fine is left blank to show it passed review:

```json
{
  "eval-top-months-chart": "The chart is missing axis labels and the months are in alphabetical order instead of chronological.",
  "eval-clean-missing-emails": ""
}
```

One way to keep this name-to-comment mapping is a file next to the eval directories called `feedback.json`.